**Q: Isn't Claude Tag basically a one-shot bot? I ask, it answers, and that's the end of it?**

A: No, it can do more than handle a single request. Claude Tag has connections (which show Claude your team's tools and available information), memory and channel instructions (which carry your corrections), untagged replies (acting on its own initiative) and routines (starting work without being asked). Combined, these features do three things. They give Claude your team's context, they let your colleagues shape its work, and they keep Claude working toward a goal for weeks instead of for only one request.